**Redirect URI / ACS URL and SP Entity ID / Audience in Claude for Government**

**Redirect URI / ACS URL** and **SP Entity ID / Audience** are the values a tenant administrator copies from the Claude for Government single sign-on card into the identity provider when creating the application there. The first is where the provider sends the user back after authentication. Its value is the same for OIDC, which calls it the Redirect URI, and SAML, which calls it the Assertion Consumer Service URL. The second is the unique identifier the provider uses to recognize the application, and providers may label it Identifier, Entity ID or Audience URI.